Requests to the Claude API that read mostly from the cache can be rejected even while the organization's limit has room left. One cause is a limit at the workspace level, which applies alongside the organization's limit. When cache reads count toward that workspace limit, it can be reached first. The rate limiter type that counts cache reads this way is `input_tokens_per_minute`.